**Intake form rules: what to ask before creating a Claude user profile**

A business that both sells an app built on Claude and resells API access can settle each new customer's user profile, the record that ties requests to that customer, from four questions on its signup form.

**1. Is this company already a customer?** If so, reuse its profile. A customer company gets one profile no matter how many of its people sign up, so a second employee joining creates nothing new.

**2. What is the customer buying?** A customer that purchases API access from you is created with `access_type: "passthrough"`. For one that uses your app, omit the field and the default `application` applies.

**3. Does the customer record have a `uprof_` ID yet?** When it is empty, call `POST /v1/user_profiles` on the Claude API once and save the ID that comes back. The call isn't idempotent, which is why the form checks your own record first.

**4. Where will the traffic go?** On the Claude API, each request for the customer carries the ID in the `anthropic-user-profile-id` header. Amazon Bedrock replaces the header with a top-level body field named `user_profile_id`. Only certain Bedrock models and endpoints take that field, and elsewhere it can return a 400, so confirm the route before enabling it.

A Bedrock answer adds two tasks. Bedrock has no profile endpoints, so create the profile in a Claude API organization or one on Claude Platform on AWS. Link your AWS account to that organization before you send any ID.